**Q: An older tutorial told me to star my Claude project so I can get to it faster, but I can't find a star anywhere. Was the feature removed?**

The feature is still there under a different name. You now pin a project in Claude for quicker access; earlier versions of the project page called this starring, which is what your tutorial showed. Pinning is one of several ways to manage a project after you create it. You can also edit the project's details, and you can archive the project or delete it. If an older walkthrough mentions a star, look for the pin option instead.